A construction firm's project system builds team names by joining the client, the site address and the contract title, and some results run past 300 characters. The developer wants a matching Claude Enterprise team for each site.

The Admin API creates one with `POST /v1/organizations/rbac_groups`, using an Enterprise Admin API key that has `write:rbac_groups`. A group's `name` has to be 1 to 255 characters, so long names must be shortened first. With the Anthropic Python SDK:

```python
import anthropic

client = anthropic.Anthropic()
site_name = "Harbor Street Site"

group = client.beta.organization.rbac_groups.create(name=site_name[:255])
print(group.id)
```

The new group is empty. It has no members, and its response shows `role_ids: []`, so no roles are attached. People are added in separate requests to the group's `/members` endpoint. Its `source_type` is `"direct"`, which marks a group the enterprise created itself and can keep changing through the API.